Before approving a rollout, engineering manager Chen Wei asks a practical question: if developers stop carrying their own keys for Claude Code, what does the shared server use to reach the models? His retail company already buys cloud services from Microsoft.

With the Claude apps gateway, a self-hosted service between Claude Code and the model provider, that credential lives on the gateway side. The provider is called the upstream, and the gateway needs one of these:

- Amazon Bedrock credentials
- Claude Platform on AWS credentials
- Google Cloud credentials
- a Microsoft Foundry resource
- an Anthropic API key

A Microsoft Foundry resource suits Chen Wei's existing setup. His team describes it in the `upstreams` block of `gateway.yaml`, in place of the Amazon Bedrock entry that the quickstart uses, and developers sign in with corporate SSO.